**Q: Claude told me in the thread that it got a 502 starting with `injection failed ("prod-readonly")`, which is our connection's name. What failed, and why doesn't it say more?**

In Claude Tag's federated agent access, Claude presents an identity token to your system in exchange for credentials. An HTTP 502 beginning `injection failed ("<connection name>")` most often means that system refused the exchange. Depending on the connection, AWS refused `AssumeRoleWithWebIdentity`, Google Cloud's token exchange refused the token, or your authorization server answered the grant with an error. If the reason adds that the sign-in was refused, one of these refusals is the cause. The reason won't say why it was refused, but your own logs can.